Non-eligible features under HIPAA readiness on the Claude API stay outside the arrangement no matter how the request turns out. Some requests return a `400` error, such as one from a HIPAA-enabled organization that sends the `thinking-display-titles-2026-12-01` beta header. Others go through: requests that include the browser use tool are not blocked. In neither case is the feature covered, so protected health information (PHI) must not be sent through it.